# How to Write an AskUserQuestion Question for a Slash Command

AskUserQuestion is the tool that a Claude Code slash command uses to present a question, a short header label and a set of options with descriptions. These steps follow the command-development skill in Anthropic's plugin-dev plugin (repository anthropics/claude-plugins-official).

**1. Check for a ready template.** The skill lists four common patterns: feature selection, environment configuration (Development, Staging, Production), priority selection (Critical, High, Medium, Low) and scope selection (Current file, Current directory, Entire project). Feature selection is the only one of the four that sets `multiSelect: true`. The priority template looks like this:

```markdown
Use AskUserQuestion:

Question: "What's the priority for this task?"
Header: "Priority"
Options:
  - Critical (Must be done immediately)
  - High (Important, do soon)
  - Medium (Standard priority)
  - Low (Nice to have)
```

**2. Make the wording specific.** Ask "Which database?" rather than "Choose option?". The question text should carry enough context to stand alone.

**3. Keep the header short.** The limit is 12 characters.

**4. Offer 2-4 options.** Give each a specific, clear label.

**5. Write the descriptions.** In 1-2 sentences, each description should explain what the option does and lay out its pros and cons, so that the user understands the implications of picking it.

**6. Balance the detail.** All options should be explained equally, with no option described more fully than its neighbors.

**7. Reread as the user.** The skill's aim is that the question guides the decision and helps the user make an informed choice.